While writing the handoff message from an orchestrating agent to a helper, a backend developer is about to paste three months of sales rows into it. The `forecasting` skill in StockPilot, the Code with Claude 2026 workshop W5, says not to. When the agent delegates to the `forecaster` callable agent, it should send only the SKU, the product flags and the horizon, **not the history rows**. The forecaster has Bash access to the same `/mnt/user/data/` directory, so it computes over the full history in its own context. The skill calls this the whole point of delegating: "the 90 rows live there, not here." Pasting the rows into the handoff would bring them into the main agent's context, which is what the subagent exists to avoid.